# Code review: a Bash setup script for Claude Code on Microsoft Foundry

A teammate submitted this script. The team's Azure resource has Opus 4.8, Sonnet 5 and Haiku 4.5 deployments, each named after its model ID.

```bash
export CLAUDE_CODE_USE_FOUNDRY=1
export ANTHROPIC_FOUNDRY_RESOURCE=my-resource
export ANTHROPIC_DEFAULT_OPUS_MODEL='claude-opus-4-8'
export ANTHROPIC_DEFAULT_SONNET_MODEL='claude-sonnet-5'
export ENABLE_PROMPT_CACHING_1H=1
```

**Model lines: approved.** Each `ANTHROPIC_DEFAULT_*_MODEL` variable should hold the name of the deployment for that model, and these two do.

**Missing Haiku line: please add.** We deployed Haiku, so it needs its own variable:

```bash
export ANTHROPIC_DEFAULT_HAIKU_MODEL='claude-haiku-4-5'
```

Background jobs like generating session titles go to Claude Code's small/fast model. That is usually a Haiku-class model, but on Microsoft Foundry Claude Code uses the primary model by default, because not every account has a Haiku deployment. Without this line, those jobs run on the primary model.

**Caching line: is this intentional?** Prompt caching is already on automatically, with a time to live (TTL) of 5 minutes. `ENABLE_PROMPT_CACHING_1H=1` asks for a 1-hour TTL, and cache writes at that TTL are billed at a higher rate. Keep the line only if we accept that cost. The PowerShell equivalent is `$env:ENABLE_PROMPT_CACHING_1H = "1"`.

**Note for anyone adapting this script.** If you point it at an Opus 4.6 or Sonnet 4.6 deployment and want the 1M token context window, append `[1m]` to the deployment name in `ANTHROPIC_DEFAULT_OPUS_MODEL` or `ANTHROPIC_DEFAULT_SONNET_MODEL`, as in `'<deployment-name>[1m]'`.